# Find the Bug: A Java Loop That Crashes on Claude's Answer

The following program calls Claude Opus 5.6 through the Claude API Java SDK. It requests adaptive thinking, in which Claude decides how much to reason, and asks for that reasoning in summarized form. `ContentBlock`, `MessageCreateParams` and `ThinkingConfigAdaptive` come from `com.anthropic.models.messages`, and `client` is an `AnthropicClient`.

```java
MessageCreateParams params = MessageCreateParams.builder()
    .model("claude-opus-5-6")
    .maxTokens(16000L)
    .thinking(ThinkingConfigAdaptive.builder().display(ThinkingConfigAdaptive.Display.SUMMARIZED).build())
    .addUserMessage("What is 27 * 453?")
    .build();

for (ContentBlock block : client.messages().create(params).content()) {
    System.out.println(block.asThinking().thinking());
}
```

Try to locate the fault before reading on.

**The request is correct.** The model id, token limit, thinking config and user message all have the right shape.

**The loop is wrong.** A `ContentBlock` holds one variant, such as a thinking block or a text block. The method `asThinking()` unwraps the thinking variant and throws when the block is anything else, so the text block carrying the answer triggers an exception.

**First repair: check before unwrapping.** The SDK pairs the unwrap with a boolean test.

```java
if (block.isThinking()) {
    System.out.println(block.asThinking().thinking());
}
```

**Second repair: use the `Optional` accessors.** `block.thinking()` and `block.text()` each return an `Optional<T>`, which `.ifPresent(...)` or `.stream().flatMap(...)` can process. A thinking block gives up its string through `t.thinking()`, and a text block through `t.text()`.

```java
block.thinking().ifPresent(t -> System.out.println("[thinking] " + t.thinking()));
block.text().ifPresent(t -> System.out.println(t.text()));
```

As written here, the first repair prints only the reasoning, while the second prints the reasoning and the answer.